**The Untrusted badge and its reasons**

**Untrusted** is the badge that the MCP Inspector web client (2.21.0 and later) puts on an `extensionsInfo` entry of a Server Card, the static JSON description of a remote MCP server, when the entry doesn't qualify as trusted. The badge comes with one of five reasons: "Card fetched over HTTP", "Card hosted on another origin", "Redirected from another origin", "Inline catalog entry", or "Remote URL has unfilled variables". An entry marked this way stays visible in the **Extensions info** list for information only, and the Inspector never uses it.